# How to measure a month of skill adoption with Get Skill Usage

This procedure uses the Claude API's beta endpoint `GET /v1/organizations/analytics/skills`, which needs a Claude Enterprise plan and an API key with the `read:analytics` scope.

**1. Request a date range.** Sending `starting_date` (inclusive) turns on rollup mode, which aggregates each skill over the whole window, and `ending_date` (exclusive) closes the range.

```
GET /v1/organizations/analytics/skills?starting_date=2026-07-01&ending_date=2026-08-01
```

**2. Read reach from `distinct_user_count`.** For a single `date` it is the number of distinct users who used the skill that day. Over a range it is recomputed as an exact distinct count for the window, never a sum of daily values, so a member active on ten days counts once.

**3. Read volume from `invocation_count`.** This is the number of uses, as opposed to the number of users. Daily values can be added together, and rollup mode returns that sum directly. A null means that invocation reporting is not enabled for the organization.

**4. Fetch `enable_count` one day at a time.** It counts the distinct accounts that enabled the skill on the requested day, on claude.ai only, and is the skill analog of plugin `install_count`. Rollup mode returns null, because adding days would double-count members who enabled the skill more than once on different days. The count is org-wide, so it is also null when `group_by[]` or `filter[]` scopes the request to `user_id`, `rbac_group_id` or `product`, and when enable reporting is not enabled for the organization.

**5. Interpret use correctly.** Steps 2 and 3 count only explicit activations, where the model or the user's slash command invokes the skill and its instructions are read into context. Installed, listed, preloaded, hook-injected or plain-file content is not counted.